**What a playground is in the Claude Code playground plugin**

Anthropic's claude-plugins-official repository on GitHub includes a plugin called playground. Adding it to a Claude Code configuration enables a skill named `playground`, titled "Playground Builder", which creates interactive HTML playgrounds. The skill describes these as self-contained single-file explorers in which a user configures something visually through controls, sees a live preview, and copies out a prompt.

The layout has three parts. Interactive controls sit on one side of the page and a live preview sits on the other. Along the bottom runs a prompt output with a copy button. A session with a playground follows that arrangement: the user adjusts the controls, explores the result visually, and then copies the generated prompt back into Claude.

The skill is meant for requests in which a user asks for an interactive playground, an explorer or a visual tool for a topic. It is aimed especially at cases where the input space is large, visual or structural and hard to express as plain text.

"Self-contained" is a firm requirement. Every playground must be one HTML file with all of its CSS and JavaScript inlined, and it may have no external dependencies. The skill gives its reason among the mistakes to avoid: "if CDN is down, playground is dead".